**Why granted code isn't in a Claude Tag session yet**

A Claude Tag session in Slack can start without the code from a GitHub repository even though an admin has already given the channel access to it. That is expected behavior: the code stays out of the session until someone's request mentions the repository by name. What the admin set up is a repository grant, and its effect is to make the repository available to clone in that channel.